# What an XML template tells Claude

An output format in a Claude prompt can be defined in JSON, in XML or in a custom template, and the definition exists so that Claude follows each formatting element the developer requires. Anthropic's daily sales report prompt shows how much an XML template can carry. An excerpt of its user turn:

```text
You're an insightful Sales Intelligence AI. Generate today's sales report.

Structure the report like this:

<report>
    <summary>
        <metric name="total_revenue">$0.00</metric>
        <metric name="units_sold">0</metric>
        <metric name="avg_order_value">$0.00</metric>
    </summary>
    <top_products>
        <product>
            <name>Product Name</name>
            <revenue>$0.00</revenue>
            <units>0</units>
        </product>
        ...
    </top_products>
```

Three ingredients share this one turn. The first sentence assigns a role, the second states the task, and "Structure the report like this:" introduces the format specification.

Inside the template, the placeholder values act as formatting samples. In the example's response, the `$0.00` revenue metric came back as `$842,567.00` and the bare `0` came back as `15,238`. The full template also has a `<region>` element with a `<growth>` field holding `0.0%`, which the response filled as `12.8%` for one region and `-2.1%` for another.

The `...` line does a different job: it marks the sample element above it as repeating. The complete template places it after `<product>`, after `<region>` and after `<item>`. Each of those appears only once as a sample, yet the example's response contained three products, three regions and three action items, every one built on the sample's structure.

A developer writing a new template can borrow both devices, giving each field a placeholder in the intended format and following each repeatable element with `...`.